HIPAA readiness narrows the Compliance API's local session endpoints, the family for sessions on users' machines, to two products. In a Claude Enterprise organization that has it enabled, those endpoints return Cowork and Claude Code sessions only. Local sessions from the other products, such as Claude in Chrome and Claude for Microsoft 365, are omitted. The captured session content is stored for 30 days.